The Plugins page in Claude began reaching Team plans first, according to a claude.com changelog entry titled "Plugins page starts rolling out to Team plans." The entry described the release as a rollout in progress, saying that Team plans were starting to get the page. It also said that Enterprise plans would follow in the coming weeks. The page gives users a single spot for finding, adding and managing skills, connectors and plugins.